**Q: I use Claude's web search every day. At what point is a question big enough that I should switch to research?**

Think about how many tool calls the job needs, meaning individual actions Claude takes such as running a search. Claude's web search suits straightforward, factual queries answerable with one or two tool calls. Claude's research feature is optimal for comprehensive information gathering that requires five or more tool calls over 1-3 minutes.

Getting info about one specific company is a web search task. Comparing business competitors means collecting and combining material from multiple sources, so it belongs to research, which creates an in-depth report from what it finds.